Someone adding a consulting model to an agent that already has a roster might try to list it among the delegates. On the `multiagent_20261001` type in Claude Managed Agents (beta), that placement is wrong: `subagents.predefined_agents` never holds a `{"type": "advisor"}` entry. The model consulted mid-turn gets its own member instead, next to `workflows` and `subagents` in the `multiagent` block, written `advisor: {"type": "enabled", "model": ...}`. Amazon Bedrock offers neither this type nor advisor models.